David Humphreys, Chairman and CEO of roofing manufacturer TAMKO Building Products, was asked by Anthropic what practical first step he would recommend for adopting AI. His reply was: "Data. Because AI is only as useful as what it can see." TAMKO itself connected Claude to its business systems, plant sensor data and document libraries.